**Sharing a working query pattern with the whole company**

After some back and forth, a platform engineer gets Claude to query Datadog the right way in one Slack thread. Other teams will hit the same problem, and he doesn't want to coach Claude again in every channel.

For teaching Claude Tag (Claude in Slack) how to use a tool correctly or follow a specific process org-wide, the place is a skill in the organization's plugin marketplace. A skill reaches every workspace and channel it's added to.

An organization Owner adds the skill, so the engineer can't do that step himself. Anyone can, however, ask Claude to open a pull request proposing the change for an admin to review:

```text
@Claude that worked. Open a PR to the skills repo so this query pattern is part of the Datadog skill.
```

Asking Claude to remember it as channel memory would normally have helped only that one channel.